Every fifteen minutes, Ikenna's sync job asks for Claude projects created since the previous run and appends them to a database. An audit later shows a few projects missing, though each run succeeded. His job starts each window exactly where the last one stopped.

The gap comes from how the Compliance API's List projects endpoint, `GET /v1/compliance/apps/projects`, behaves under polling. When filtering with `created_at.gte` (created at or after a time) or `created_at.gt` (created after a time), a newly created project can appear behind projects that were already returned. A window that begins at the newest timestamp seen can therefore skip it.

Ikenna fixes the job in two steps. Each polling window now starts well before the previous poll began, so consecutive windows overlap. Because overlap returns some projects twice, he deduplicates the results by the project `id` before writing them.